# How to Insert Content into a Zoom Mail Draft from a Mail Plugin

A mail plugin is an app built with the Zoom Apps SDK that runs inside the Zoom client and can, for example, insert email templates or meeting links into a message. These steps follow the Zoom Mail reference in the partner-built Zoom plugin for Claude, part of the anthropics/knowledge-work-plugins repository.

**1. Confirm the account.** The reference requires a Zoom Workplace account of Pro tier or above (Pro+) that has Zoom Mail.

**2. Install the SDK.**

```bash
npm install @zoom/appssdk
```

**3. Configure it and check where it is running.** The reference states that the SDK's mail features work only in the Mail tab of the Zoom client, so the running context matters. It reports `"mailTab"` when the app is running in Zoom Mail. The reference also warns against declaring `let zoomSdk`, which causes a redeclaration error because the SDK already defines `window.zoomSdk` globally.

```javascript
let sdk = window.zoomSdk;

async function init() {
  try {
    const configResponse = await sdk.config({
      popout: true,
      capabilities: ['insertContentToMailActiveEditor'],
      version: '0.16'
    });

    console.log('Running in context:', configResponse.runningContext);
  } catch (error) {
    console.error('Not running inside Zoom client:', error);
  }
}
```

**4. Insert the HTML.** Any HTML that the plugin puts into the Zoom Mail editor has to comply with Tiptap specifications, according to the reference. Its example adds one paragraph to the active mail composer:

```javascript
await sdk.insertContentToMailActiveEditor({
  html: '<p>This content will be inserted into the email body.</p>'
});
```